"Does it only help with ad images, or does it handle tracking and lead problems too?" A performance marketer at a home-renovation firm asks this while looking for Claude tools that span her work on Facebook and Instagram.

The Meta Ads Skills - Automations.app plugin in the Claude marketplace reaches well beyond creative. Its twelve skills, according to its listing, cover eight areas: Business Portfolio, Facebook and Instagram placements, creative QA (quality checks on ad variants), Meta Pixel and Conversions API, catalog ads, lead quality, attribution, and experiments. For her question, the tracking side falls under Meta Pixel and Conversions API and attribution, while her concern about weak inquiries falls under lead quality. Image and format checks belong to creative QA and placements.